Three to five clear pillars make up the investment thesis in an equity research initiation report. Every pillar needs specific data behind it and a quantified financial impact, and the thesis names its catalysts with timelines attached. These content-quality checks appear in the Quality Control Checklist for Initiation Reports, shipped with the initiating-coverage skill in the equity-research plugin of Anthropic's anthropics/financial-services GitHub repository.